**Custom telemetry labels in Claude Code**

Claude Code exports usage telemetry through OpenTelemetry, and an organization can label that data with custom attributes such as a department or team. The labels go in the `OTEL_RESOURCE_ATTRIBUTES` environment variable as key=value pairs separated by commas.

The character set is narrow. Only US-ASCII characters are allowed, and within that range control characters, whitespace, double quotes, commas, semicolons and backslashes are excluded. Inside a value, a character outside the allowed range is percent-encoded, and an equals sign is written as `%3D`. A space becomes `%20`:

```bash
export OTEL_RESOURCE_ATTRIBUTES="org.name=Example%20Organization"
```

Local sessions in the Code tab of Claude Desktop get their labels by a different route. Desktop itself sets both `OTEL_RESOURCE_ATTRIBUTES` and `OTEL_SERVICE_NAME` in those sessions. For that reason, when no managed source sets either variable, Claude Code ignores them in user, project or local settings files. An administrator supplies custom attributes, a service name, or both in the `env` block of a Claude Code MDM policy or managed settings file. This `managed-settings.json` sets a department and a service name:

```json
{
  "env": {
    "OTEL_RESOURCE_ATTRIBUTES": "department=engineering",
    "OTEL_SERVICE_NAME": "engineering-claude-code"
  }
}
```

Two conditions must both hold before local Code tab sessions use these two variables from that block. First, the policy or file must not set the `policyHelper` key. Second, developers must be using Claude Desktop v4.20458.0 or later with a Claude account.